Searching biomedical literature, reading biology and medicine preprints, reaching academic publications through journal access, and working with collaborative research data in a repository from Sage Bionetworks are four capabilities that Anthropic's bio-research plugin offers through MCP servers. When Claude follows the plugin's `start` skill and reports which servers are connected, these four appear together under the heading "Literature & Data Sources".